pandas is the Python library that the `xlsx` skill in Anthropic's claude-agent-sdk-demos Excel demo recommends for data analysis, visualization and basic operations. By default `read_excel` loads the first sheet, and passing `sheet_name=None` returns every sheet as a dict. The `head`, `info` and `describe` methods give a preview, column info and statistics, and `to_excel` writes a file.

```python
import pandas as pd

df = pd.read_excel('file.xlsx')
all_sheets = pd.read_excel('file.xlsx', sheet_name=None)

df.head()
df.info()
df.describe()

df.to_excel('output.xlsx', index=False)
```